**Q: I script Claude Code and branch off existing conversations. Can I choose the ID of the branched session myself?**

Yes. Branching a conversation into a new session is called forking, and Claude Code 2.0.73 (December 19, 2025) added support for custom session IDs when forking. It takes a combination of flags: `--session-id`, plus either `--resume` or `--continue`, plus `--fork-session`.

```bash
claude --continue --fork-session --session-id <your-session-id>
claude --resume <name> --fork-session --session-id <your-session-id>
```

Replace the placeholders with your own values. In both forms `--fork-session` requests the fork and `--session-id` supplies the custom ID, while `--resume` or `--continue` picks up the existing session.